# Worked Example: Taking Over a Community .blend File with Claude's Blender Connector

An artist opens a .blend file from the community and wants to understand it before making changes. Claude Desktop is running on the same machine, with the Blender connector added and the connection started.

**First, understanding the setup.** The active object has a Geometry Nodes modifier that someone else built. The artist asks:

> Walk through the Geometry Nodes modifier on the active object. Explain what each node group does in the order data flows through them, and write your notes as frame labels inside the node editor so the explanation is saved in the file.

Claude explains the groups in data-flow order and places its notes in the node editor as frame labels.

**Second, checking dependencies.** A material looks removable, so the artist asks:

> List everything in this file that uses the "Glass_Tinted" material, including objects, node groups, and Geometry Nodes setups. Tell me what would break if I removed it.

The answer arrives before anything is deleted, so the artist can decide with the list in hand.

**Third, fixing names.** Objects, collections and materials still carry default names from earlier iterations. The artist has Claude rename these data blocks to match their contents and flag misleading names, such as a collection called "rocks" that holds only pebble meshes.

**Last, saving.** Claude has been operating on the open scene through Blender's Python API, not editing the .blend file itself. The labels and new names exist in the session, and they are written to disk when the artist saves in Blender.